Kwame supports an accounting team whose agent prepares spreadsheets. After the output format shifted, he wants to know which skills each version of the agent carried, and which of those were his team's custom ones.

He can read this from the Claude API's List Agent Versions endpoint (beta, Managed Agents), `GET /v1/agents/{agent_id}/versions`. In the example response, every entry in a version's `skills` array has `skill_id`, `type` and `version`:

```json
"skills": [
  {"skill_id": "xlsx", "type": "anthropic", "version": "1"},
  {"skill_id": "skill_011CZkZFNu9hAbo3jZPRgTmx", "type": "custom", "version": "2"}
]
```

The `type` field separates the two kinds: `"anthropic"` for a skill such as `xlsx`, and `"custom"` for one with a `skill_...` ID. Kwame needs to handle one difference in data types. A skill's `version` is a string such as `"2"`, whereas the agent's own `version` is an integer such as 1.